The deployment name in Claude in Microsoft Foundry is what you pass in the `model` parameter of API requests. It defaults to the model ID, you can customize it (for example, `my-claude-deployment`), and it cannot be changed after creation. A custom name takes the place of the model ID, as in this Python SDK call:

```python
import os
from anthropic import AnthropicFoundry

client = AnthropicFoundry(
    api_key=os.environ.get("ANTHROPIC_FOUNDRY_API_KEY"),
    resource="example-resource",
)

message = client.messages.create(
    model="my-claude-deployment",
    max_tokens=1024,
    messages=[{"role": "user", "content": "Hello!"}],
)
```